**Hooks as enforcement for the feedback loop**

Hooks are the mechanism an organization uses when it wants Claude's feedback loop, the practice of Claude verifying its own work, to be guaranteed. Claude Academy's AI-native SDLC playbook lists two controls that get enforced this way. The first is verification before a task is reported done. The second is the block that stops the agent from editing test files during a fix. Both are implemented as hooks where the guarantee is wanted.